Legacy ZDR is the single arrangement under which any form of Claude Managed Agents (beta) is eligible for zero data retention (ZDR), and it covers only self-hosted Managed Agents. Outside that exception, Managed Agents is not ZDR-eligible. A Managed Agents session is a stateful resource, and its transcript persists until you delete it.